An accountant who automates reports on a Windows PC wants Claude to reach a small internal server. Partway through a guided setup he notices that the certificate step is written as shell commands and asks whether a version exists for his system.

One does. The certificate commands in `/create-docker-mcp-tunnel`, from the mcp-tunnels plugin, are written for Linux and macOS. They use OpenSSL to generate a CA (certificate authority) and a server certificate, which the tunnel's proxy uses to terminate its inner TLS handshake.

The MCP tunnels quickstart in Anthropic's documentation also has a Windows PowerShell variant of this step. The command tells Claude to offer that variant if the user is on Windows, so the accountant can generate his certificates with the PowerShell version instead of the Linux and macOS one.